**Briefing for reviewers of a shrink diff**

Shrink is the step in the openshell-policy reference (anthropics/claude-quickstarts) that proposes removing network grants an agent profile has stopped using. It relies on connection evidence that the audit collector gathers from NVIDIA OpenShell sandboxes over a window of time. Several behaviours affect how far its output can be trusted.

*Age is invisible to it.* Uses are counted by rule name across the window. A grant added yesterday shows no use, and so does one that promote renamed because the name was taken. Both are listed for removal, so the diff has to be read.

*It sees one machine.* The ledger, stops, evidence and starting grants are files on a single sandbox host. Run on one host, shrink would remove a rule that is used only on another. A fleet would need those four in a shared store, which the reference does not build.

*Removals are usually remembered.* For each destination it removes, the same diff adds a line to `revoked.txt`, the list that promote skips. When only one of two rules reaching a destination goes, no line is added and promote will offer that rule again. Matching is textual, so a wildcard host entry misses the hosts under it.

*Gaps block it.* Shrink refuses any window containing a gap in the evidence, because it fails toward keeping access. An agent can cause a gap by killing its sandbox's main process: the sandbox is replaced under the same name and the collector cannot resume the old stream. `--allow-missing-evidence` overrides the refusal once the `audit_gap` entries have been read. A gateway restart also loses the log buffer, which is recorded as a gap for every sandbox the collector was following.